**How do I tell live, archived, and deleted projects apart in the new projects experience data?**

Check `project_status`. Every row from the Claude Enterprise Analytics API endpoint `/v1/organizations/analytics/projects` includes it. The value is `active` or `archived`, and it is `null` for a deleted project.

Don't use `project_name` for this test. It is `null` in three cases: the project is private, the project was deleted, or the project has no name. Reading the two fields together narrows things down. A row with `project_status` of `active` and a `null` name is a private or unnamed project, and those two fields can't tell you which. A deleted project has `null` in both fields.